**Q: So `sources` on `anthropic_beta_claude_tag_slack_channel` mixes two ID styles, the `sl…_` prefixed ones and Slack's native ones? Want to confirm before I parse them.**

That's right. The read-only `sources` schema of this Anthropic Terraform provider resource, which reports the settings level each Claude Tag setting comes from, uses two kinds of identifiers.

The first kind appears at the channel, parent channel and workspace levels. `slack_channel` and `slack_parent_channel` have `slack_channel_id`, with the prefix `slch_`, and `slack_workspace` has `slack_workspace_id`, with the prefix `slws_`.

The second kind is Slack's own, found inside `slack_grid_channel.slack`. There, `channel_id` starts with `C` or `G` (such as `C0456EFGH`) and `workspace_id` starts with `T` (such as `T0123ABCD`).

A parser therefore needs to expect `slch_` or `slws_` at three levels, and `C`, `G` or `T` in the grid channel's `slack` object.